**When ineligible customers must stay on standard data retention**

Suppose your product runs on Claude Platform and one of your customers does not qualify for zero data retention (ZDR). You are required to use standard data retention for that customer on every model that Anthropic's eligibility requirement covers. The requirement reaches a specific set of models, so confirm whether the model you serve is among them. The process that identifies who qualifies on those models is the end-customer ZDR eligibility check.